`next_page` in a Get Activity Summaries response (`GET /v1/organizations/analytics/summaries`, beta, Claude API) is currently always null. The endpoint shares the `data` / `next_page` envelope of the other analytics list endpoints, but it returns the day series in full on a single page. As a result, the optional `page` query parameter, which takes an opaque cursor from a previous response's `next_page`, never has a value to receive. Access needs a Claude Enterprise plan and the `read:analytics` scope.